Owen has a working progress panel for a Claude agent that builds a feature from one prompt. Now his testers want to type a follow-up note to the agent while it is still working.

His panel follows the usual todo-tracking pattern in the Agent SDK, in Python or TypeScript, which uses single-shot `query()` calls: one prompt goes in and the application reads the messages that come back. In Python:

```python
async for message in query(prompt=prompt, options=options):
    ...
```

Streaming input is the Agent SDK feature for his new requirement. It sends messages to a running agent and can be used in place of those single-shot calls. The checklist itself still depends on the session having the task-tracking tools, such as `TaskCreate` and `TaskUpdate`. They are default on Claude Opus 4.7, Claude Sonnet 4.6, Claude Haiku 4.5 and earlier models, and other models need an opt-in such as `CLAUDE_CODE_ENABLE_TODO_TOOLS=1`.